**Claude's side and Perplexity's side of the Perplexity Computer plugin**

The Perplexity Computer plugin, found in the Claude marketplace, passes dashboards from Claude to Perplexity Computer so that the user can go on building them. Its listing assigns different roles to the two products. In the comparison below, "thread" means the new Perplexity thread in which Computer rebuilds a dashboard.

| Question | Claude | Perplexity |
|---|---|---|
| What happens to the dashboard? | It is sent from here | It is rebuilt here and can be developed further |
| What happens with the thread? | The user can read its status and messages | The user can keep working on it |
| What happens with files? | The user can see them and get download links | Computer produces them |

On cost, the listing names only one side: "Usage is billed against your Perplexity account credits."

Four tools are supplied with the plugin: `read_thread`, `list_thread_assets`, `create_asset_download` and `import-claude-dashboard-from-url`. One name refers to importing a Claude dashboard, and the other three refer to a thread, its assets and a download.

A user who wants to check on a handed-off dashboard can stay in Claude to read the thread's status, look through its messages, see which files exist and obtain links to download them. A user who wants to keep working on the rebuilt dashboard can do so in the thread in Perplexity.